**Questions and answers for callers of `@anthropic-ai/sdk`**

The answers below follow the CLAUDE.md file of anthropic-sdk-typescript, the repository of the Anthropic TypeScript SDK.

*If I set an `anthropic-beta` header myself, does it take effect?*
Yes. `options.headers` is merged last, so an explicit `anthropic-beta` header from the caller wins.

*Who supplies the structured outputs beta string when I call `parse`?*
`parse` adds `structured-outputs-2025-12-15` itself.

*Why is `zod` not an ordinary dependency of the SDK?*
The helpers receive zod schemas that callers write themselves, which means the SDK has to work with the caller's copy of the library. `zod` is therefore declared as an optional peer dependency.

*Can older code still refer to `toolUseBlock`?*
It can. The name remains as an alias for `toolUse` and is marked `@deprecated`.

*Why does passing `unrestrictedPaths` to the environment worker raise an error?*
The old behavior of that option can't be honored at all, so the worker throws when the option is passed.

*What does `AnthropicAws` do with an `authToken`?*
`AnthropicAws` is one of the SDK's platform clients, which are released as separate packages. It takes an `authToken`, an option that the environment helpers pass, but it signs instead of sending the token.

*What does `apiKey: null` mean on a platform client?*
With `apiKey: null`, the client never reads the platform's key variable.